# Code review: an MCP client's ID-JAG request and its test matrix

The change adds MCP Enterprise-Managed Authorization to a client. It sends these Token Exchange (RFC 8693) parameters to the enterprise identity provider (IdP) to obtain an ID-JAG, the Identity Assertion JWT Authorization Grant:

```text
requested_token_type = urn:ietf:params:oauth:token-type:id-jag
subject_token        = <Identity Assertion saved at login>
subject_token_type   = <type of that assertion>
audience             = <resource identifier of the MCP server>
```

The proposed tests use Keycloak, Okta, PingFederate and Descope as issuers.

**Comment 1.** `audience` must carry the issuer identifier of the MCP Authorization Server. The MCP server's resource identifier goes in the optional `resource` parameter.

**Comment 2.** Move Keycloak to the accepting side of the matrix, because that is its documented role. The support is Experimental, exists since 26.7.0 and needs the `identity-assertion-jwt` feature flag. Keycloak's guide targets revision 01 of the IETF ID-JAG draft.

**Comment 3.** Okta can issue through Cross App Access (XAA), which is Available for both roles. The issuing included in Okta SSO for Identity Engine orgs stops at 250 ID-JAGs per user per resource app per month, so a test loop with one user and one resource app can reach the cap. Going higher requires Okta for AI Agents.

**Comment 4.** Pin PingFederate to 13.1 or later, where both roles are Available. It issues by token exchange on an SP connection, and accepting uses an OAuth assertion grant IdP connection.

**Comment 5.** Descope can be tested both ways, with both roles Available. Agentic Identity Hub issues ID-JAGs for agents by token exchange. As acceptor, Descope validates against per-tenant trusted issuers and returns its own access tokens.